Claude Code Security was the earlier name of Claude Security, Anthropic's product that scans codebases for vulnerabilities and drafts targeted patches. Under the earlier name it was offered as a limited research preview. The public beta that followed on April 30, 2026 carried the name Claude Security and was open to all Claude Enterprise customers.